**Asked for a permission the token seems to have**

Raj, a mobile developer, can read documents through a remote service connected to Claude Code, but one edit action is refused. The error names a permission, and he is fairly sure his token already lists it:

```text
MCP server "<name>" needs additional permissions (scope: "<scope>") — run /mcp to re-authenticate
```

Claude Code shows this when an MCP server refuses a tool call with HTTP 403 `insufficient_scope`. A scope is a permission granted to a token, and the server uses this response to ask you to authorize one. The named scope is sometimes one the token already lists, so Raj's observation is consistent with the message.

He runs `/mcp`, selects the server, and authenticates again from its menu. This wording appears from v2.1.274; earlier versions used a different message for the same refusal.